Priya teaches an evening course on technology and society at a community college. For a unit comparing AI companies, she wants one accurate sentence on what Anthropic, the maker of Claude, says it is trying to build and where protecting users fits.

Anthropic's published approach to user safety gives her that sentence. The company states its mission as creating AI systems that are reliable, interpretable, and steerable, and it describes user safety as core to that mission. Her slide can quote the three adjectives exactly and mark user safety as central in Anthropic's own account.

For a concrete follow-up, she can list the features Anthropic has introduced for Claude: detection models that flag potentially harmful content, safety filters on prompts, and enhanced safety filters. Anthropic says these features are not failsafe, and that caveat belongs on the slide too.